**More agents, better results? I'm tempted to let every one of our Claude Managed Agents agents use workflow runs, including the small FAQ bot.**

Leave the FAQ bot out. In Claude Managed Agents (beta), every agent in a dynamic workflow run uses tokens, so runs should be kept to the tasks that need them. A job with many pieces, such as hundreds of documents, is a good fit. A simple agent that answers one question at a time is not, and it should have workflows off.

On the `multiagent_20261001` type workflows are enabled by default, so off has to be explicit:

```
workflows: {"type": "disabled"}
```

For the agents that keep workflows, add a conditional system-prompt line stating when a run should start.